A freelance bookkeeper keeps some clients' books in QuickBooks Online and others in Xero. She already works in Claude for much of her day and wonders whether she can check and change those books from there instead of switching between programs.

The Claude marketplace on claude.com has a listing for this, called NumbersGame MCP. Its summary line reads: "Query and update QuickBooks Online and Xero from Claude — invoices, bills, reports, and reconciliations." It suits her case because it covers both accounting systems and works in both directions, reading from the books and changing them. The four kinds of work named in that line are invoices, bills, reports and reconciliations. To start, she opens the listing at claude.com/marketplace/plugins/numbersgame-mcp and uses the "Add to Claude" link, which opens in a new tab.